A startup founder's recording bot gives up on the first failed join, so it misses every call where she arrives a few seconds after it does. The bot holds a Zoom OBF (On-Behalf-Of) token, which requires the authorizing user to be in the meeting. For that reason the bot-authentication reference in the partner-built Zoom plugin for Claude recommends retry logic:

```javascript
async function joinWithRetry(joinOptions, maxRetries = 5) {
  for (let i = 0; i < maxRetries; i++) {
    try {
      await ZoomMtg.join(joinOptions);
      return; // Success
    } catch (error) {
      if (error.code === 'MEETING_FAIL_AUTHORIZED_USER_NOT_INMEETING') {
        console.log(`User not in meeting yet. Retry ${i + 1}/${maxRetries}`);
        await sleep(3000); // Wait 3 seconds
      } else {
        throw error; // Different error, don't retry
      }
    }
  }
  throw new Error('Max retries exceeded - user never joined meeting');
}
```

The function tries up to 5 times by default and waits 3 seconds after each user-not-present error, a code returned by Meeting SDK v6.6.10 and later. Any other error is rethrown without a retry.